Nothing new under `slab/`, nothing new under `safeguards-data/slab/`: for a platform that holds the bucket and has sent test requests through its workspace with Enterprise Frontier Safeguards (EFS) on, that result leaves the setup unverified. New objects in one of those two locations are the signal that EFS on Claude Platform is working. When they fail to arrive, the next move is to go through the checks for an Amazon S3 bucket or those for a Cloud Storage bucket.